**A new organization does not inherit ZDR**

Suppose a company adds a second organization under an account whose first organization already has zero data retention. The second one isn't covered automatically, and the Anthropic account team has to enable the arrangement for it separately. This applies on Claude Models on Google Cloud (Anthropic managed), Claude Platform on AWS, and the Claude API, because the organization is the unit of enablement for Legacy ZDR on all three.